**Q: I'm about to put only the STS host in `injectHosts` for my AWS access key in Claude Code's sandbox settings. It gets added on top of the hosts the key already works with, correct?**

It does not add on top. The `injectHosts` list on the access key ID's `sandbox.credentials.envVars` entry replaces the default, and the default is every allowed host. A list that holds only the STS or IAM host leaves out everything else.

Put two things in the list: the STS or IAM host named in the sandbox network proxy's message, and the other hosts the access key needs, such as `*.amazonaws.com`. This edit is how you allow STS and IAM calls beyond `GetCallerIdentity`. If managed settings mask the access key ID, an admin needs to add the host.